**Forum thread: planning a web-crawling agent on the Claude API before writing code**

**Question.** My agent will crawl dozens of pages and take screenshots per task. Its model runs the preserved-thinking check. What has to be decided up front?

**Accepted answer.** That check compares the conversation as sent, so changing earlier content from the client has a price. Three decisions belong at the start.

*Result size.* Trim page text and downscale screenshots before the first request that includes them. Collapsing them to one-liners in client code afterwards invalidates every thinking block past the rewritten turn, and Anthropic's migration guide for preserved thinking gives no workaround. Later clearing should use server-side context editing or compaction.

*Tool list.* Declare tools at the beginning and mark the rarely used ones with `defer_loading`, which remains valid throughout the conversation. Editing `tools` or `system` midway restarts the prompt cache and, on your model, invalidates thinking blocks in the history.

*Delegation.* A crawl that only has to answer "which page lists the price?" is self-contained, so give it to a subagent. The nested loop absorbs the heavy results, can use a cheaper model, and returns one line. It starts a fresh prefix without the parent's cache. Keep the crawl in the parent if the deciding model must see the pages to judge well.

**Comment.** Do my three-turn lookup tasks need this too?

**Reply.** They do not need the loop levers. Context editing (window space), compaction (a lower bill in long sessions only), pruning (finished phases) and subagents (bulky intermediates) matter for deep loops with bulky accumulating results. On short loops they only add overhead.